**Q: I'm using the Zoom plugin for Claude and want to build an RTMS bot. Am I right that it takes more than just the rtms skill?**

You are right. The RTMS (Real-Time Media Streams) bot guide in the partner-built Zoom plugin, in Anthropic's anthropics/knowledge-work-plugins repository, lists three required skills:

| Skill | Purpose |
|---|---|
| zoom-rest-api | Triggers the RTMS start |
| rtms | Handles the WebSocket connection and media processing |
| webhooks | Receives the `meeting.rtms_started` event |

The guide marks the REST trigger as optional, because RTMS can also be started manually from the Zoom client. The webhooks skill covers the event through which Zoom sends the signaling and media WebSocket URLs.